**Just need a curl one-liner for a workspace's rate limits. Is the version header mandatory?**

This command calls List Workspace Rate Limits on the Claude API at `api.anthropic.com`:

```bash
curl https://api.anthropic.com/v1/organizations/workspaces/$WORKSPACE_ID/rate_limits -H 'anthropic-version: 2026-10-21' -H "Authorization: Bearer $ANTHROPIC_API_KEY"
```

Set `$WORKSPACE_ID` to the ID of the workspace and `$ANTHROPIC_API_KEY` to your key, which is sent as a bearer token in the `Authorization` header. The `anthropic-version` header is optional for this endpoint; the command above includes it with the value `2026-10-21`. As written, the call has no query parameters, so it returns only groups and limiter types that have a workspace-level override, all in a single page.